Coming back to a Claude Code project after time away, you'll want to know what got done, which pull requests you can review, and whether any thread is held up on a question for you. The threads that need your input are grouped under **Waiting on you**. All of this status is displayed in the Overview pane of Projects, a public beta feature on Pro, Max, Ultra, Team, and Enterprise plans.